Oskar manages laptops for an engineering firm. He has already set company rules for Claude Code on each machine, and staff are about to sign in to an organization run from Anthropic's Enterprise Admin Console. He asks which of his local rules survive.

Claude Code 2.1.337 changed sign-in to an Enterprise Admin Console organization so that it keeps four things from the computer, under two different conditions. The computer's managed allow rules and its default mode are kept. Its status line and its MCP server list are also kept, unless the console has its own.

So if the firm's console defines an MCP server list but no status line, Oskar's local status line, allow rules and default mode stay, while his local server list is not kept.